Pulling structured fields out of free-text clinical notes raises two questions: where each value came from, and what happens when a value is missing. Anthropic's healthcare plugin, published in the anthropics/healthcare GitHub repository, answers both with one skill. Values are cited to a span of the note's own words, absences are returned as explicit nulls, and the fields themselves come from a user-defined schema. That skill is clinical-note-extract, declared in its SKILL.md as `clinical-note-extract-skill`.